**Writing my first Deny policy. For a Zero Data Retention workspace on Claude Platform on AWS, do uploads and batches each need a separate statement?**

No, one statement holds both actions, with the workspace ARN as its resource:

```json
{
  "Version": "2012-10-17",
  "Statement": [
    {
      "Effect": "Deny",
      "Action": [
        "aws-external-anthropic:CreateBatchInference",
        "aws-external-anthropic:CreateFile"
      ],
      "Resource": "arn:aws:aws-external-anthropic:us-west-2:123456789012:workspace/wrkspc_01AbCdEf23GhIj"
    }
  ]
}
```

Replace the region, account ID and `wrkspc_...` ID with those of your Zero Data Retention (ZDR) workspace. What this blocks is the creation of new batches and files; the remaining file and batch actions are untouched unless you add them to the list. Since the policy contains only a Deny, the principal also needs an Allow policy before it can call anything.